`kubectl -n mcp-tunnel get pods,secrets` is the check after you delete the Secrets of a departing Helm install of a Claude Enterprise MCP tunnel. It should list nothing from the install, apart from any renewal pods that stay on Argo CD. If a failed setup Job or its pods remain, remove the Job and its objects:

```bash
kubectl delete job,sa,role,rolebinding,netpol -n mcp-tunnel \
  --field-selector metadata.name=mcp-tunnel-setup
```

With Argo CD, if an object stays, remove its `argocd.argoproj.io/hook-finalizer` finalizer, for example with `kubectl edit`.